Every morning, a pub-quiz generator has Claude look up facts online before writing its questions. Now and then a response comes back unfinished, with no error attached. The developer's patch throws that response away and starts the whole job over.

The app uses web search, which is a server tool on the Claude API. Requests that use server tools might end with this stop reason:

```json
{ "stop_reason": "pause_turn" }
```

A `pause_turn` value marks a paused response that can be continued, so the restart is unnecessary. The quiz generator should make a subsequent Messages API request and pass the paused response back in it as-is, without trimming, summarizing or rewording it. The conversation then continues. The API might return this stop reason or might not, so the code checks `stop_reason` on each response and sends the follow-up request when it finds `pause_turn`.